# How to change human review and transcript copies for a Workspace

The Claude API's Update Workspace endpoint (`POST /v1/organizations/workspaces/{workspace_id}`, beta organization API) groups three settings under `inference_data_privacy`: `human_review`, `safeguards_storage` and `transcripts_storage`. Together they decide where retained inference data and transcript copies go and whether Anthropic's human review applies.

1. **Choose a credential.** Use an OAuth token, or an API key that belongs to a user or a service account. An Admin API key won't work for human review or transcripts. Its only permitted change is setting `safeguards_storage` to `none`, and then only for an organization on zero data retention and only when the change doesn't detach storage.

2. **Send the beta value.** The `anthropic-beta` header must include `efs-2026-10-01`.

3. **Include only the members to change.** An omitted member stays as it is. Null is not accepted for `inference_data_privacy` or for any of its three members.

4. **Set human review.** Its `type` is `"enabled"` or `"disabled"` and applies from now on. Choosing `disabled` needs Anthropic's approval.

```http
POST /v1/organizations/workspaces/{workspace_id}
anthropic-beta: efs-2026-10-01

{
  "inference_data_privacy": {
    "human_review": { "type": "enabled" }
  }
}
```

This request leaves both storage settings untouched.

5. **Decide on transcript copies.** `transcripts_storage` governs copies of the Workspace's transcripts and its cases, which are Anthropic's safety findings about those transcripts. Once the change takes effect, `external` sends them to the External Storage named by `external_storage_id`. Picking `internal` means no External Storage, and as a result no more copies are made.